Doc comments on a struct's fields can feed into the schema that describes a tool's input to Claude. With the beta Anthropic Rust SDK, a developer declares the input as a struct with two derives, `serde::Deserialize` and `schemars::JsonSchema`, and the `schemars` crate reads both the type and those comments. This replaces a hand-written JSON schema. The struct is passed as the type argument of `Tool::for_type`, and the resulting tool joins the request through the params builder's `.add_tool(tool)`.

```rust
#[derive(serde::Deserialize, schemars::JsonSchema)]
struct GetWeather {
    /// The city to look up
    city: String,
}

let tool = Tool::for_type::<GetWeather>("get_weather")
    .description("Get the weather in a city");
```